**Parent organization reports and a program status webhook in the Anthropic C# SDK**

Usage and cost reports became filterable and groupable by parent organization in the Anthropic C# SDK on 2026-11-09. On the same date, organization webhook endpoints started accepting a newly added event for updates to a user profile's program status, named `user_profile.program_status_updated`. The release that carried both features was 13.7.0, which is also the version where the models `claude-fable-5-2` and `claude-mythos-5-2` were added.